"Name-keyed set" is how the Claude API's preserved-thinking check treats `tools` when it validates a replayed `thinking` block against the conversation that produced it, on models such as Claude Fable 5.2 and Claude Opus 5.5. Tools are matched by name, so their position in the array is irrelevant. A tool field left at its default does not count as a difference either. Changing a definition still counts, as when a date is rendered into a tool's description between requests.